# Spend limit changes in the Compliance API activity feed

Claude's Compliance API exposes an activity feed at `GET /v1/compliance/activities`, a paginated list of events for the authenticated tenant (the caller's parent organization, or the organization itself when it has no parent). One of the event types in that feed is `workspace_spend_limit_updated`, whose schema is the `WorkspaceSpendLimitUpdated` object. It is recorded when the amount of a workspace-level API spend limit is changed. Creating such a limit and deleting one are separate types, `workspace_spend_limit_created` and `workspace_spend_limit_deleted`.

Two fields describe the change itself. `previous_limit_usd` holds the threshold as it stood before the change, and `limit_usd` holds the threshold after it. Each is optional, and each may be a number or null, so a given activity may not supply both amounts.

The unit deserves attention. Although both names end in `_usd`, the values are expressed in USD cents. An activity with `previous_limit_usd` of 50000 and `limit_usd` of 75000 describes a limit raised from $500 to $750, not from $50,000 to $75,000. Dividing by 100 converts either field to dollars.

A further field, `request_source`, takes one of three string values: `"admin_api"`, `"console"`, or `"unspecified"`. It is optional and nullable as well, which means a reader of the feed meets five cases in total: the three strings, a null, and no field at all.

The workspace-level event is distinct from `workspace_member_spend_limit_updated`, which records an update to a per-member Claude Code spend limit amount and carries `new_limit_usd` instead.